# Which setting keeps Claude Code steady across upgrades? A guide for gateway administrators

When Claude Code runs behind an LLM gateway (an organization's service that forwards requests to a model provider), several behaviors can move on a version upgrade with no error to signal it. Start from the behavior you want to hold still.

**You want new sessions always to open on the same model.** Set `ANTHROPIC_DEFAULT_MODEL`. Check versions first, because this variable needs Claude Code v2.1.236 or later.

**You want an alias such as `opus` or `sonnet` to keep pointing to one model.** Use the `ANTHROPIC_DEFAULT_*_MODEL` variables. `ANTHROPIC_DEFAULT_OPUS_MODEL` is one of them. These variables govern alias resolution, a separate matter from the starting model that `ANTHROPIC_DEFAULT_MODEL` sets.

**You want Claude Code's assumptions about a model's capabilities to stay fixed.** These assumptions cover adaptive reasoning, the effort parameter, and the context window. The options depend on naming and connection:

| Situation | Choice |
| :- | :- |
| The gateway can serve Anthropic's model names | Route Anthropic model IDs at the gateway |
| The gateway uses its own alias | Add a `modelOverrides` entry mapping the Anthropic model ID to that alias |
| Claude Code is on a cloud provider connection | Declaring a pinned model's capabilities is an alternative to both |

**You want built-in feature-flag defaults to stay put.** This concerns sessions that don't fetch feature flags from Anthropic. The setting that does the job is the version pin itself, meaning `requiredMaximumVersion` or `DISABLE_UPDATES`. The second applies when the organization distributes Claude Code through its own channel.